**Q: Any way to put a project on hold in Claude Desktop's Code tab so it stops starting new sessions?**

Use Pause Project, which Claude Desktop v1.24012.0 (2026-07-21) added to Code. You turn it on from settings, and it pauses two things: the project's coordinator and the spawning of new sessions. While a project is paused, Claude Desktop shows a Resume banner above the composer, the box where you type messages. If you come back to a project and see that banner, the project has been paused.